**Incident review: token exchanges fail after a signing key rotation**

*Setup.* A Java service calls the Claude API through Workload Identity Federation (WIF), exchanging a JWT from the company's identity provider for a short-lived Anthropic token. The federation issuer uses `inline` mode, in which the provider's public keys (its JSON Web Key Set, or JWKS) are set on the issuer itself.

*Detection.* The logs filled with `UnexpectedStatusCodeException`, which is how the Java SDK reports a failed exchange. It carried the HTTP status, `401`, along with the error details from the response body. The SDK also supplied the request ID, something every Anthropic SDK except C# and PHP does, whether on the error, in the exception's response headers or in the message.

*First hypothesis.* The engineer suspected an old token, because a JWT whose `exp` lies in the past by more than the 30-second skew window is denied with `401 authentication_error`. Ruling that out meant confirming that the provider was projecting a fresh token and that the SDK was rereading the token file. Both were true.

*Diagnosis.* Deny reasons are recorded per attempt in the Claude Console's authentication history, at `https://platform.claude.com/keys/workload-identity?tab=history`. A `sub` claim failing the rule's `subject_prefix` would have shown `match_subject_prefix`, and a multi-workspace rule called without a workspace would have shown `workspace_id_required`. Neither appeared. The provider had rotated its signing key, so new JWTs were signed with a key absent from the JWKS.

*Fix.* The team updated the issuer with the rotated keys, the remedy for `inline` mode. The same `401` covers a stale JWKS or a failed JWKS fetch; for issuers in `discovery` or `explicit_url` mode, the check is whether the JWKS endpoint is reachable on port 443.